**Arguments of `user_tool_confirmation(id, decision)` (Managed Agents, Rust SDK)**

`BetaManagedAgentsEventParams::user_tool_confirmation` takes two values. `id` is the `id` of the paused call, and `decision` is `BetaManagedAgentsUserToolConfirmationResult::Allow` or `::Deny`. The same constructor serves `AgentToolUse`, `AgentMcpToolUse` and `AgentCustomToolUse` calls in Claude Managed Agents (beta). In this closure, `send` is your helper around `events.send`.

```rust
use anthropic::types::beta::sessions::events::{
    BetaManagedAgentsEventParams as UserEvent,
    BetaManagedAgentsUserToolConfirmationResult as Decision,
};

let confirm = |id: &str, allowed: bool| {
    let decision = if allowed { Decision::Allow } else { Decision::Deny };
    send(UserEvent::user_tool_confirmation(id, decision))
};
```